A pilot team at an engineering consultancy was supposed to keep running on a shared key file, yet after Ibrahim added Google account login to the same configuration, the team got a login screen and the file went unused.

This is the precedence rule in Claude Desktop on 3P with Google Cloud's Agent Platform (formerly Vertex AI). When `inferenceVertexOAuthClientId` and `inferenceVertexCredentialsFile` (the path to a service-account JSON file) are both set and `inferenceCredentialKind` is not, in-app Google sign-in takes precedence. The credentials file is ignored, and the app logs a multi-credential warning, which Ibrahim can look for to confirm the cause.

He has two ways to force the credentials file. One is to set `inferenceCredentialKind` to `vendor-profile`. The other is to remove the OAuth client keys, `inferenceVertexOAuthClientId` and `inferenceVertexOAuthClientSecret`, from the pilot team's configuration.